**Q: I always DM Claude in Slack so I don't clutter our channels. That's the considerate default, right?**

The recommended default for Claude Tag (Claude in Slack) is the opposite: when more than one surface would work, prefer a channel. Claude can draw on channel work in later threads, and teammates can find it, redirect it or build on it. A one-to-one DM is visible only to you and sits outside channel and workspace memory.

Use a team channel for shared work the team should see and steer. Keep the one-to-one DM for personal tasks that run on your own claude.ai connectors, or for data that shouldn't run through a shared channel connection, meaning a tool an admin linked for the whole channel.